Suppose a support app has a backlog of questions that its users really asked. Those requests belong in the test when a developer compares how Claude responds at `low`, `medium`, `high` and any higher effort levels that the model offers, because token counts depend on the prompt and the model. Reading each reply matters alongside the numbers for tokens and time. Real requests in place of a sample prompt, plus a read of the answers, is the recommended way to run a Claude API effort sweep.